A fitness app already has a Claude-powered coaching chat, with a JavaScript loop that reads session events until the agent is done. Now the team is adding twelve-week training plans that get scored against a checklist, and a developer assumes the loop needs a new stopping rule.

It doesn't. Those scored plans are outcomes in Claude Managed Agents (beta), started with `user.define_outcome`, and the drain loop's exit check is the same with outcomes as without them:

```javascript
if (event.type === 'session.status_idle' && event.stop_reason?.type !== 'requires_action') {
  break;
}
```

The first half waits for the session to go idle. The second half keeps the loop open when the stop reason is `requires_action`, which means the session is waiting on the client. Outcome events such as `span.outcome_evaluation_end` arrive on the same stream and are useful for showing progress, but they shouldn't be the only reason to exit.